Revenue, headcount cost and cash get month-end commentary even in a period when they moved by less than the firm's materiality threshold, the level of variance that otherwise decides whether a line is flagged. These three lines make up the "always comment" list of variance-commentary, a skill in the month-end-closer agent plugin of Anthropic's GitHub repository anthropics/financial-services.